**Sessions hold the conversation, so I get why `/v1/sessions` has retention caveats. Agent and environment endpoints are treated differently though, aren't they?**

They aren't. The data handling status of Claude Managed Agents (beta) names three endpoints, and all three carry the same status:

- `/v1/agents`
- `/v1/sessions`
- `/v1/environments`

For each of them, Managed Agents is not eligible for HIPAA, and that exclusion extends to every Managed Agents sub-feature. They are also not eligible for zero data retention (ZDR), with one exception: self-hosted Managed Agents under Legacy ZDR. A call to `/v1/agents` or `/v1/environments` therefore falls under the same terms as a call to `/v1/sessions`.